# Worked Example: An Alts Brief When No Positions Come Back

An advisor using Anthropic's Claude for Financial Advisors plugin asks for an alts brief, a meeting prep document on alternative investments, for the Whitmore Trust. The alts-brief skill sends reads (data pulls) to the alts platforms. Suppose one returns `NOTHING FOUND` and the others return `NOT CONNECTED`, so no read returns positions.

**Handling the empty result.** The skill's rule is that an empty result is an answer, not a gap to fill. Claude is told never to fabricate commitment amounts, NAVs (net asset values), call/distribution history, fund names, or performance metrics. Missing data is marked "not available" or "— pending [source]" and is never guessed. A related rule says a zero is not the same as "not reported", so an unreported figure is not written as zero.

**Deciding what the file holds.** Client data is treated as confidential, so the brief includes only what this review of the Whitmore Trust needs.

**Writing the chat reply.** The reply leads with the brief's Executive Summary, which here says that the reads returned no positions. Ordinarily Claude then offers two to four directions that the run can actually deliver. Where no read returned positions, it offers fewer, or none. In this case the close offers the manual fallback instead: upload a statement or export, or paste position details.

Had a platform returned positions, the position table and the flags would stay in the file rather than being repeated in chat.